A `SessionEnd` hook on Claude Code's self-hosted runner faces a new consequence for running long as of version 2.1.333. On some Linux hosts, a hook that passes its time limit also ends the background programs it started. The Claude Code changelog gives two ways to handle this: finish in time, or use the post-session hook.